**Q: My understanding is that `CLAUDE_CODE_EVEN_MORE_DANGEROUSLY_SKIP_PERMISSIONS` silences delete prompts everywhere in Claude Code, plan mode included. Right?**

No, its reach is narrower. Removals skip the prompt only while the session is in `bypassPermissions` mode itself, and plan mode doesn't count. It also covers only what the critical-path check, Claude Code's guard on dangerous `rm` and `rmdir` targets, flags in the Bash and Monitor tools.

One part of that scope is easy to miss: the flagged set includes commands Claude Code can't fully parse, and those run with no prompt too. The variable requires Claude Code v2.1.311 or later and allows commands like `rm -rf ~` without asking, so reserve it for an isolated environment you can afford to lose.